A peptide chemist at a small biotech company has run out of fresh starting molecules for her MRSA project and wants new sequences to consider.

EDEN-AMP addresses this. It is the antibiotic design capability of the EDEN by Basecamp Research connector for Claude, and it generates novel antimicrobial peptide (AMP) candidates. The candidates come with predicted potency against 11 drug-resistant bacterial strains. MRSA is among them, along with Acinetobacter baumannii and Pseudomonas aeruginosa, so colleagues working on those two bacteria could use it as well.

The connector's tools include `generate_antimicrobial_peptides`. The chemist should keep in mind that the potency is a prediction and that the connector is for research use only.